Customer economics, annual recurring revenue (ARR) cohorts, net retention and revenue quality are the four subjects that one private-equity command in Anthropic's Claude for Financial Services repository (`anthropics/financial-services`) asks Claude to analyze. To do that work, the command directs Claude to load a skill: its text opens with "Load the `unit-economics` skill" and goes on to list those subjects. Skill and slash command share a name, so the command in the private-equity plugin is also `unit-economics`.